**Weird one: the Claude API accepts my structured outputs schema, but my Java build of the same request fails the SDK's own check. Who's right, and how do I get unblocked?**

Look at your Claude Java SDK version first. The SDK validates the schema locally, without sending a request, and an outdated version might refuse a schema that the API's remote validation accepts.

For compatibility issues like this, disable the local check with a second argument to `outputConfig`:

```java
import com.anthropic.core.JsonSchemaLocalValidation;

// on MessageCreateParams.builder()
.outputConfig(BookList.class, JsonSchemaLocalValidation.NO)
```

`BookList` stands for the class your schema is derived from, so substitute your own. The flag affects only the SDK's check. The API still validates the JSON schema when the request arrives.